**Client swap is done in a branch. Anything else to verify before we move real traffic from Google managed Claude to Anthropic managed?**

Besides model IDs, four checks belong in a migration from Claude Models on Google Cloud (Google managed) to Claude Models on Google Cloud (Anthropic managed):

* **Features:** Confirm feature support for each feature your code uses.
* **Location:** If you call a multi-region or regional endpoint today, find out which location the Anthropic managed offering uses.
* **Data retention:** If any workload relies on a zero data retention (ZDR) arrangement, review data retention before moving it.
* **Rate limits:** Check the Anthropic managed offering's rate limits before production traffic moves.